**Q: Quick check: the REQUIRED items from a policy-monitor sweep need deciding before launch, and the ADVISABLE ones can wait?**

That matches the Next steps checklist in the sweep report template of the `policy-monitor` skill (ai-governance-legal plugin, anthropics/claude-for-legal), with one addition. REQUIRED updates, where the AI policy misrepresents current practice, need decisions before the associated use cases go live, or immediately if those use cases are already live. ADVISABLE updates, where the policy is silent but not in conflict, are lower urgency and can be addressed at the next policy refresh. The checklist also includes adding any flagged use cases to the registry and the date of the next scheduled sweep.